**Q: I'm writing my own SSE parser for the Claude Messages API. Which events make up a web fetch, and how do I pair the call with its result?**

The call opens with `content_block_start` holding a `server_tool_use` block named `web_fetch`. Its URL arrives through `content_block_delta` as an `input_json_delta`, inside `partial_json`:

```sse
event: content_block_start
data: {"type": "content_block_start", "index": 1, "content_block": {"type": "server_tool_use", "id": "srvtoolu_xyz789", "name": "web_fetch"}}

event: content_block_delta
data: {"type": "content_block_delta", "index": 1, "delta": {"type": "input_json_delta", "partial_json": "{\"url\":\"https://example.com/article\"}"}}

// Pause while fetch runs

event: content_block_start
data: {"type": "content_block_start", "index": 2, "content_block": {"type": "web_fetch_tool_result", "tool_use_id": "srvtoolu_xyz789", "content": {"type": "web_fetch_result", "url": "https://example.com/article", "content": {"type": "document", "source": {"type": "text", "media_type": "text/plain", "data": "Article content..."}}}}}
```

After the retrieval pause, another `content_block_start` brings the `web_fetch_tool_result`. Match its `tool_use_id` to the call's `id`. Inside is a `web_fetch_result` with the `url` and a `document`, and Claude's response continues afterward.